**Three repos, three habits: one uses Poetry carets, one pins exact versions, one uses ranges with uv. How should each ask for version 1 of Anthropic's Python SDK?**

Keep each repo's own convention when you rewrite the `anthropic` requirement:

- Range: `anthropic>=1,<2`
- Compatible release: `anthropic~=1.0`, or `^1.0` in Poetry
- Exact pin: `anthropic==<latest 1.x>`, filled in with the newest 1.x release

Run `pip index versions anthropic` beforehand to confirm that a 1.x release is published and to find the number for the exact pin.

After editing the manifest, regenerate the lockfile with the tool that repo already uses: `poetry lock` for the Poetry project, `uv lock` for the uv one, and `pip-compile` or `pipenv lock` where those apply. The environment must be Python 3.10 or newer for 1.x.